The release notes for Claude Platform track the Claude API, the client SDKs and the Claude Console, listing the latest changes first. Two neighboring products keep their histories elsewhere. Claude Code's updates are in the CHANGELOG.md of the `claude-code` repository, and the release notes for Claude Apps are published in the Claude Help Center.